"Advisors do their best work with the full picture of a client in front of them," according to a statement on Anthropic's page for Claude for Financial Advisors. The company behind it said that client relationships built on its platform can travel with the advisor once the platform is connected to Claude, staying inside a firm's existing permissions and controls. That company and platform is Salesforce.